A nursing student switched Claude's menus to Korean and then tried talking to it out loud to rehearse for an oral exam. He expected the spoken conversation to follow the menus, and he was puzzled that changing them had not been enough. The explanation is that voice mode in Claude has its own language setting, separate from the display language. The display language, chosen in the "Language" section under the profile icon on web and desktop, governs the interface. The voice setting governs the language Claude speaks and listens to in voice mode. To practise aloud in Korean, he opens Settings > General, finds Voice > Language, and chooses a language there.